Enterprise Frontier Safeguards (EFS, in beta) has a limit on protected health information (PHI). On Claude Platform, Claude Platform on AWS, and Claude Models on Google Cloud (Anthropic managed), accepting the terms opens EFS only to organizations that don't process PHI, even if the company has a Business Associate Agreement (BAA) with Anthropic. A company with a BAA also cannot currently get EFS on Amazon Bedrock or Claude Models on Google Cloud (Google managed).